Requests for a Terraform-managed Claude Managed Agents agent on Amazon Bedrock always carry `managed-agents-2026-04-01` in the `anthropic-beta` header, along with the Anthropic Terraform provider's own `betas`. Further header values for a single agent go in the `betas` argument of its `anthropic_beta_bedrock_agent` resource, and editing only that list is an in-place update. The fix for a listed value that the API no longer accepts is to correct the list, then apply with this command:

```shell
terraform apply -refresh=false
```